Gareth, a platform engineer, wants his Claude Code plugin to run checks at certain moments, and he needs to know how the configuration file for that is laid out.

Those checks are hooks, and the made-up `code-quality` plugin in plugin-dev's plugin-structure skill (anthropics/claude-plugins-official) defines them in `hooks/hooks.json`. The top-level keys are hook event names, here `PreToolUse` and `Stop`. Each event holds an array of entries, and each entry has a `matcher` and a `hooks` array. Every hook in that array has a `type`, its `prompt` or `command`, and a `timeout`. The example's `Stop` event shows the nesting:

```json
{
  "Stop": [
    {
      "matcher": ".*",
      "hooks": [
        {
          "type": "command",
          "command": "bash ${CLAUDE_PLUGIN_ROOT}/hooks/scripts/validate-commit.sh",
          "timeout": 45
        }
      ]
    }
  ]
}
```

The `PreToolUse` entry has the same shape, with `"type": "prompt"` and a `prompt` field in place of `command`.